Moving `acme/api` from write access to read-only on a Claude Tag Bundle is a repository change, and a repository change records an event. An admin can make such a move through the Claude Tag API (beta, Claude Enterprise organizations only) by sending the Bundle's `repositories` and `read_only_repositories` lists together in one request. The place where the resulting event is recorded is the Claude Tag Activity Feed.